Consistent Claude Code telemetry across a whole organization comes from settings that individual users cannot switch off, according to the ROI guide in the anthropics/claude-code-monitoring-guide repository. The guide reaches that state with managed settings: the telemetry configuration is distributed by an MDM solution or configuration management tool, after which, it says, "Users can't disable telemetry". The file to create and deploy is `managed-settings.json`.